**Transcript storage in the `anthropic_beta_workspace` resource**

The Anthropic Terraform provider, which is in public beta, manages an Anthropic organization and Claude Managed Agents resources as code. Its `anthropic_beta_workspace` resource represents a workspace together with the arguments that are still in beta. One of them, `inference_data_privacy`, attaches External Storage.

Inside `inference_data_privacy`, the `transcripts_storage` attribute decides where copies of the workspace's transcripts and its cases go. Cases are Anthropic's safety findings about those transcripts. The attribute has three nested attributes, each optional: `external`, `internal` and `none`. With `external`, the copies go to an External Storage once the attach takes effect. With `internal`, there is no External Storage, so no copies are made. When `transcripts_storage` is left out, a new workspace gets `internal` and an existing workspace keeps the value it has.

Only `external` has an argument in the schema. It is `external_storage_id`, an optional string holding the External Storage ID, and such IDs start with `estrg_`. Claude Platform on AWS has an exception: there, storage whose `provider_config.type` is `aws` is identified by its bucket ARN instead.

```
arn:<partition>:s3:::<bucket_name>
```

Here `<partition>` stands for the partition of the region in which the bucket sits.

The schema lists no arguments under `transcripts_storage.internal` or `transcripts_storage.none`. The same holds for the sibling attribute `safeguards_storage`, which sets where the data retained by Anthropic's safeguards systems goes: its `internal` and `none` attributes have no listed arguments either.